**Decision guide: does the Voyado Customer Engagement plugin fit the task?**

A person browsing the Claude marketplace can check a task against what the Voyado Customer Engagement plugin is described as doing. The starting point is the data. This plugin is for accessing, analyzing and building with one's own Voyado Customer Engagement data, so the first thing to confirm is that the task concerns that data.

When it does, the task can be matched to one of the uses that the plugin's marketplace listing describes.

If the goal is an answer, the plugin fits, because the listing says that users can ask questions about their Voyado Customer Engagement data.

If the goal is to understand results, performance analysis is a stated capability.

If the goal is a deliverable, the listing names three that users can build: dashboards, summaries and briefs.

If the goal is to tell Voyado how something could be better, the plugin has a tool for that as well. It sends improvement suggestions to Voyado, and it is described as optional.

These uses differ in direction. Questions, performance analysis, dashboards, summaries and briefs all work from the user's Voyado Customer Engagement data and give something to the user. The optional suggestion tool goes the other way, carrying an idea for improvement to Voyado.